**Where the value for `environment_id` comes from in Ruby**

A Claude Managed Agents session is started with an `environment_id`, and that value looks like `env_...`. Ruby code that provisions its own environment gets the value from the `id` of a newly created environment object. Producing the object takes a name and a configuration hash, both handed to `client.beta.environments.create`:

```ruby
env = client.beta.environments.create(
  name: "build-env",
  config: {
    type: "cloud",
    networking: {type: "limited", allow_package_managers: true, allow_mcp_servers: true}
  }
)
env.id # env_...
```